**How to roll out Claude Opus 5.6 to production**

These steps apply to Messages API applications that are switching to Claude Opus 5.6. All but one hold for every starting model.

1. **Tune the request in development.** Run your workload at several effort levels instead of assuming that one level fits. Look again at your output token limit, and review your prompts for the new model.

2. **Prepare for refusals.** Decide what the application does when Claude Opus 5.6 refuses a request, and set up a fallback before users depend on the new model.

3. **Settle capacity if you hold a Priority Tier commitment.** This step is conditional. It concerns teams that leave Claude Opus 4.8, Opus 4.7, Opus 4.6, Opus 4.5 or Opus 4.1 and have a commitment. Those teams need a capacity plan for Claude Opus 5.6 that does not include Priority Tier.

4. **Test before any production switch.** Exercise the migrated code in a development environment first. Changing only the model ID can make requests that work on your current model return a 400 error on Claude Opus 5.6, and a development run is a place to find such requests.

5. **Shift heavy traffic in stages.** On the Claude API, move a heavy load to Claude Opus 5.6 gradually instead of sending all of it at once.

A team coming from Claude Opus 5.5 skips step 3 and does the other four. A team coming from Claude Opus 4.8 with a commitment does all five.